The Claude SDK can learn where the identity provider's JWT is in two ways when it loads a Workload Identity Federation profile (a named config file). If the profile is silent on the matter, the SDK falls back to the environment variable `ANTHROPIC_IDENTITY_TOKEN_FILE` or `ANTHROPIC_IDENTITY_TOKEN`. To pin a file path in the profile, add `identity_token` inside `authentication`:

```json
{
  "authentication": {
    "type": "oidc_federation",
    "federation_rule_id": "fdrl_...",
    "service_account_id": "svac_...",
    "identity_token": {"source": "file", "path": "/var/run/secrets/anthropic.com/token"}
  }
}
```